**Filling in two blank header values**

A QA engineer named Ingrid is assembling a collection of saved requests for her team. One request archives a store of credentials used by agents. She has the URL ready, but the version and beta header fields are still empty, and she doesn't want to guess at dates.

Her request targets the Claude API's Archive a Vault endpoint, `POST /v1/vaults/{vault_id}/archive`, which is in beta. A vault holds credentials that agents use during sessions. Anthropic's examples for this endpoint send these two headers:

```
anthropic-version: 2026-10-21
anthropic-beta: managed-agents-2026-04-01
```

The dates differ: the version value is `2026-10-21`, while the beta value ends in `2026-04-01`. The same pair appears in the examples for `api.anthropic.com`, for Claude Platform on AWS and for Google Cloud (Anthropic managed), so Ingrid can reuse them in all three saved requests.